**Decision guide: where does each piece of eval information go?**

An eval created with `/claude-api build-eval` stores each variant of a Claude-powered app in its own directory, and the report builder looks for each kind of information in a particular place.

**Is it a score, a perf metric or a tag for one case?** It goes in `results.jsonl`. The report has no data without this file.

**Is it the conversation itself?** It goes in `traces/<id>_rep<k>.json`, a JSON list of turns. A question about AAPL's price, for instance, runs through five turns: `system`, `user`, a `tool_call` to `get_quote`, a `tool_result` and the final `assistant` reply. The eval runner writes traces and `results.jsonl` for every variant, and the two together are sufficient when only a baseline exists.

**Is it an image, screenshot or generated file?** Save it as a sidecar file and reference it in `attachments` so that it appears inline in the report. Direction decides the location: inputs attach to the `results.jsonl` row, and outputs attach to the trace turn.

**Is it the reason for a change?** Write it in `change.md` in the non-baseline variant's directory. The first non-heading line serves as the one-line description. When the file is missing, readers of the Harness Changes panel see that a metric moved and get no explanation of the cause.

**Is it structured metadata about the variant?** Use the optional `summary.json`, which takes `description`, `label`, `target` and `suspicious`. The value of `target` is one of four strings:

- `"system_prompt"`
- `"skill"`
- `"tools"`
- `"code"`

Skipping `summary.json` is acceptable, because the report builder then uses the first line of `change.md`.